An administrator whose Team or Enterprise organization already has computer use enabled may ask whether a second setting is required before Claude can click and type in approved desktop apps from Claude Code. Anthropic's answer, in the Claude changelog on December 4, 2026, was no: "If computer use is already on for your organization, you don't need to turn on anything else for Claude Code." The statement concerns the beta named computer use in Claude Code.